# Help desk answers for Claude Desktop v20.3155.1 (2026-12-24)

**Where did the Claude Design window go?**
This version removed it. A link to Claude Design opens the Design page inside Claude's main window, or in your browser.

The remaining answers apply to third-party (3P) deployments.

**Why can't I sign in to our Google connectors?**
One cause lies with the organization's own Google OAuth client. Google refuses a client that isn't marked for AI agents, and sign-in then fails. An administrator marks the client in the Google Cloud console. This version also added a reminder about it to the Setup window.

**My skill saved, but it shows a caution. Did the scan fail?**
The caution appears on certain skills that the scan passed. With skill scanning (`skillScanningEnabled`), v20.3155.1 began to let people save skills that contain Office files, most kinds of programs, and most archives other than .zip, and it put a caution on them.

**Claude used to refuse `cd out && rm -rf *` in the Code tab on Windows. What changed?**
That command is a delete in Git Bash that doesn't spell out what it removes. In Auto mode, v20.3155.1 handed the decision on such deletes to the mode's safety check, in place of the earlier refusal.

**A colleague on the same version still gets refused. Why?**
Look at the rules that apply to that session. Where a deny or ask rule covers files or Bash commands, Claude continues to refuse these deletes.